`source` and `org_limit` accompany `type` and `value` on every limiter in the default response of the Claude Rate Limits API workspace endpoint, `/v1/organizations/workspaces/{workspace_id}/rate_limits`. That response holds overrides only, so `source` is `{"type": "workspace"}`. The `org_limit` field gives the organization-level value for the same limiter, and it is `null` when the organization has no configured limit for that limiter type. A sample:

```json
{
  "type": "requests_per_minute",
  "value": 1000,
  "org_limit": 4000,
  "source": { "type": "workspace" }
}
```